One kind of premature ending survived Anthropic's persistence test on Claude Fable 5.2: the turn that itemizes what is left and then stops. Endings that requested permission or volunteered to continue were mostly eliminated. The test replayed recorded agentic coding sessions at `medium` effort, and overall roughly half as many of them finished with work that could still have been carried forward, at a cost of around 30 percent more output tokens. The change being tested was a version of the "Finishing work" system prompt text, which tells the model to persist through ordinary obstacles.